**Missing name or profile on a new External Storage entry**

An organization can register its own bucket as External Storage without a display name and without a binding to a user profile. The Claude Compliance API activity feed reflects either case by leaving a field out of the `org_external_storage_created` entry. With no name set, `display_name` does not appear. With no bound profile, `user_profile_id` does not appear; otherwise it carries that profile's tagged ID. Code that reads `GET /v1/compliance/activities` should treat both fields as optional.